Proof that a turn is over in Claude Managed Agents (beta) comes from an event, and a stream that simply stops yielding items offers none. Only termination, or an idle state that needs no action from the client, qualifies. A C# loop that exits having seen neither should reconnect. On the idle event, print the raw stop reason type together with `StopDetails`, where a refusal can appear. A boolean named `done` tracks all of this:

```csharp
bool done = false;
await foreach (var e in stream.Enumerate())
{
    if (e.Value is BetaManagedAgentsSessionStatusTerminatedEvent) done = true;
    if (e.Value is BetaManagedAgentsSessionStatusIdleEvent idle)
    {
        Console.WriteLine($"{idle.StopReason.Type.Raw()} {idle.StopDetails}");
        done = idle.StopReason.Value is not BetaManagedAgentsSessionRequiresAction;
    }
    if (done) break;
}
bool mustReconnect = !done;
```